**Before I hook our GIS Cloud account up to Claude, I'd like to know what it's capable of removing. What kinds of deletion does it have tools for?**

The GIS Cloud MCP server, which gives Claude its GIS Cloud tools, includes deletion tools for several object types. On the mapping side there are `delete_map`, `delete_layer`, `delete_feature` and `delete_bookmark`. For tabular data it has `delete_table` and `delete_table_row`. Forms and files are covered by `delete_form` and `delete_file`. According to GIS Cloud's Claude marketplace listing, the server uses a propose-confirm model, so you approve every write, and destructive actions are clearly flagged.